**Evaluation dataset (prompt evaluation with Claude)**

An evaluation dataset is a collection of input examples, called test cases, that get fed into a prompt under test. As the Claude Academy course "Claude with Amazon Bedrock" describes it, each test case is combined with the prompt, and the result is sent to Claude. Reading the responses shows how well the prompt performs across different scenarios. In the course's AWS example, each test case is a description of a coding task.